Seer is the AI debugging agent built by Sentry, the software monitoring platform. At its launch, Seer used Claude to analyze Sentry's telemetry, meaning the error context that Sentry collects, such as stack traces, profiling data, logs, spans and metrics. From that analysis, Seer identified the root causes of issues and suggested code fixes to developers.